**Q: We added a lot of workarounds to our agent harness for an older Claude model. After an upgrade, leftover scaffolding is harmless at worst, isn't it?**

Anthropic argues otherwise. Its April 2, 2026 article on agent harness design says that removing dead weight from a harness is important because it can bottleneck Claude's performance. A harness encodes assumptions about what Claude can't do on its own, and the article holds that those assumptions must be re-tested with each step change in capability. Its example is the context resets added for Sonnet 4.5, which became dead weight with Opus 4.5. Over time, the article says, an application's structure and boundaries should be pruned by asking "what can I stop doing?"